**Q: I renew `claude auth login` on our CI runner on schedule, but its in-app Workforce Identity sign-in in Claude Code still ends. We have Omit offline_access turned on. Related?**

A: Yes. Claude Code renews in-app Workforce Identity or Entra ID sign-in with a refresh token from your identity provider. If the provider returns none, for example because **Omit offline_access** is on, the in-app sign-in ends when its token expires.

For a scheduled or CI job in that situation, give the job's computer its own credential instead. Set the credential in managed settings that also name your organization. The organization's ID matters: without it, the computer ignores your Enterprise Admin Console completely.